Priya, a physiotherapist, has been offered a post at another clinic and keeps circling the same pros and cons in her notebook. She wants someone to point out what she has not considered.

Claude's voice mode, in which she talks and Claude answers aloud, is suited to thinking and deciding. Claude follows the whole conversation and asks questions that show what she is missing. It helps with a job offer like hers, a business plan, or any decision that will not settle.

The same feature helps after her meeting with the clinic director. Priya can talk through what happened as it comes back to her, and Claude keeps track of the pieces. The voice conversation is saved like any chat, so she can later ask for the decisions and action items as text.